When an AI use case touches employee, customer or behavioral data, an AI impact assessment alone is probably not enough, and a PIA (privacy impact assessment) is likely needed as well. To get that work moving alongside the AI assessment, Claude is told to recommend `/privacy-legal:pia-generation [use case]`, on the condition that the plugin providing it is installed. This instruction is the privacy handoff, one of the cross-plugin handoffs in Step 5 of use-case-triage, a skill in the ai-governance-legal plugin of Anthropic's claude-for-legal repository.